Halfway through setup, a lawyer at a small software firm is asked for recently signed agreements, but he can't get at them until a colleague returns next week. The commercial-legal plugin in anthropics/claude-for-legal lets him carry on. For uploads and seed documents (the signed agreements from which the plugin extracts a team's actual positions), its cold-start-interview skill has Claude give three options and then actually wait for his reply. The wording is: "Paste the contents, share a file path, or say 'skip for now.' If you skip, I'll flag the gap in your practice profile so you can fill it later." The practice profile is the plain-text configuration file that every skill in the plugin reads, so a skipped upload is recorded there as an open item he can complete once the files are at hand.